Revenue by geography or a quarterly breakdown calls for a stacked bar, while revenue by product or the composition of market size calls for a stacked area. DCF sensitivity and correlation matrices go on a heatmap, and trends over time, whether revenue, margins or stock price, go on a line chart. These pairings appear under "When to Use Each Chart Type" in the Task 4 chart-generation reference of Anthropic's initiating-coverage skill, published in `anthropics/financial-services`.